**Can `tool_info` tell me whether a tool has network or file access?**

No. In Inference hooks (Claude Enterprise only), `tool_info` sits on each `tool_use` block of a tool call frame and says who runs or provides the tool, not what the tool can reach. It has up to five fields:

| Field | Appears on |
| --- | --- |
| `type` | Every tool |
| `tool_type` | Every platform tool and some client tools |
| `toolset_name` | Some tools |
| `origin` | Some third-party tools |
| `verified_origin` | Every tool that has `origin` |

A field that's unknown or doesn't apply is left out and is never `null`. Test for a missing key, and expect objects as small as `{"type": "client"}`.